**Can I attach a spending cap to a session after it starts?**

*I kicked off a Claude Managed Agents session and forgot the budget. I figured I'd just add one now. Also, if I lift a cap for a while, can I put it back later?*

Neither is possible. In Claude Managed Agents (beta), a session budget, the cap on that session's spend at public list prices, has to be set when the session is created. A session created without a budget cannot be given one afterward.

A session that does have a cap can have it changed or removed, but removal is one-way: after you take the cap off, you cannot set a new one on that session. Include a budget in every session you create, and change the cap instead of removing it if you want to keep a limit.